**Troubleshooting: a submitted agent proxy credential takes no traffic**

*Symptom.* A teammate submitted a credential for the Claude Code agent proxy through a provisioning link, but the credential is not being used for outbound requests from sessions.

*Background.* A provisioning link is a one-time link that an organization owner generates so that someone without the owner role can put a credential into a target agent proxy profile. An agent proxy rule decides what happens to a session's outbound requests that match it. Both leave traces in the Compliance API feed at GET `/v1/compliance/activities`.

*Check 1: was the link issued and used?* Look for `ccr_agent_proxy_provisioning_link_generated`, then `ccr_agent_proxy_provisioning_link_submitted`. The submission is accompanied by `ccr_agent_proxy_credential_created`, but that event shows only that the credential exists.

*Check 2: did an owner act?* A submission creates the credential together with a rule that is disabled, so no traffic flows until an organization owner enables the credential. The three remaining types in the link flow tell you what followed: `ccr_agent_proxy_provisioning_link_enabled`, `ccr_agent_proxy_provisioning_credential_rejected` and, for links that were never filled, `ccr_agent_proxy_provisioning_link_revoked`. If the submission has neither an enablement nor a rejection after it, ask an owner to review the credential.

*Check 3: did a rule change?* Rule changes are logged as `ccr_agent_proxy_rule_created`, `ccr_agent_proxy_rule_updated` and `ccr_agent_proxy_rule_deleted`. An update replaces everything that the rule matches and does. The host name patterns in the update event are therefore the rule's whole set afterwards, and a pattern missing from that event is no longer part of the rule.

While searching, keep paging until `has_more` is `false`, because a page can hold fewer than `limit` activities while more remain.